**Q: How do I get a locally saved Claude scheduled task into the cloud? I assume it keeps asking permission the same way afterward.**

Open the task's menu and select **Move to cloud**. Claude Desktop can also move tasks saved on your computer automatically while the app is open. A task that uses a folder still needs your computer after the move.

Your assumption about permissions is wrong for folders, though. Once a task has moved, its runs can read, change, and run commands on files in the task's folders without waiting for anyone's approval, whatever permission mode the task has. Deletion is the exception: runs delete files in those folders only after a person approves.